**Users say a single deny "poisons" the whole conversation. I wrote the Inference hooks server and keep no state, so how?**

The conversation carries the state for you. Every request in a Claude Enterprise conversation includes the whole conversation, so the denied message travels again with each later message. If your AI security server evaluates the whole transcript, it finds the same content and denies those requests as well.

Users get unstuck by removing the denied content from what the app sends next, and that includes any file Claude would read again. The steps vary by app; editing the message in claude.ai and running `/rewind` in Claude Code are two examples.